**Q: I'm new to Claude and have started using it for nearly everything. Is it okay to make an important decision based only on what it says?**

No. Anthropic's guidance is that you should not rely on Claude as a singular source of truth, and that any high-stakes advice it gives deserves careful scrutiny. The reason is that Claude can occasionally "hallucinate," meaning it produces incorrect or misleading responses while trying to help, and those responses can look correct even when they are very mistaken. For a decision with serious consequences, treat Claude's answer as one input, examine it closely, and check it against other sources before you act.